After a suspicious process turns up on a web server, a DevOps engineer spends two days scrubbing it and still doesn't trust it.

Michael Moore of Anthropic argues in "Seven security projects for defenders to start now" (December 2026) that flexibility matters as much as hardening. If infrastructure is defined in code and built from known-good images, a team can replace a suspect host instead of cleaning it, once it has captured the evidence needed to investigate. If credentials are short-lived and rotation is automated, they can be rotated quickly. Signing keys, CA roots, and secrets held by third parties need separate plans.

Moore also advises building and testing the switches you would want in an emergency, such as cutting off a vendor's access, disabling a feature, or running a service in a degraded mode. With known-good images in place, the engineer could capture evidence and then replace the server.